**Am I reading it right that the finance plugin in Anthropic's knowledge-work-plugins repository uses the same product for mail and for office documents?**

You are. The finance plugin treats email and office suite as two separate connector categories, with the placeholders `~~email` and `~~office suite`. A placeholder is the label that plugin files use for whatever tool the user connects in a category. Microsoft 365 is the included server for both of them. The plugin's connector table names no other options for either category, and shows only a dash in that column. This sets the two apart from the plugin's four other categories, which all name alternatives. The general rule still applies, though: the plugin's `.mcp.json` pre-configures specific MCP servers, and any MCP server in the category works.